An engineer submits a message batch by mistake on Claude Models on Google Cloud (Anthropic managed) and wants to cancel it with `POST /v1/messages/batches/{message_batch_id}/cancel`. The IAM permission for submitting through `POST /v1/messages/batches` (`messageBatches.create`) doesn't cover that route, and neither does the one for `DELETE /v1/messages/batches/{message_batch_id}` (`messageBatches.delete`). The route needs `messageBatches.cancel`. An engineer with `roles/claude.user` or `roles/claude.admin` has all three, whereas `roles/claude.viewer` supplies none.